# Reading guide for attorneys reviewing an employment-legal investigation memo

An attorney who receives a memo from the internal-investigation skill of Anthropic's employment-legal plugin, found in the claude-for-legal repository, can check it against the skill's template, which the skill says follows standard internal investigation memorandum practice.

**Heading.** The work-product header comes first and varies with the user's role. The status line reads PRELIMINARY DRAFT, and To and From await the attorney.

**Executive Summary.** It appears first although it is written last. In 2-3 paragraphs it should give the allegation in plain terms, summarize scope and methodology, list key findings as bullets (Sustained / Not Sustained / Inconclusive) and state recommended actions.

**Background and Scope.** Look for the triggering event, each logged issue as a numbered allegation, anything explicitly not investigated and why, the dates of the alleged conduct and the dates of the investigation itself.

**Methodology.** This part lists interviews by witness, role, date and notes. It also covers document categories with volume and date range, other sources such as policies and HR records, and limitations, including sources requested but not obtained.

**Factual Findings.** There should be one section per allegation, and the material should not be arranged by witness or purely by chronology. Bracketed log entry IDs tie statements to the investigation log, significant documents are quoted, and conflicts between accounts are shown directly.

**The remaining body.** Credibility Assessment, Relevant Policies, Conclusions and Recommendations follow in that order.

**Appendices.** Appendix A (Chronology of Events) is auto-generated from log entries ordered by `date_of_event`, when the event occurred, and not by `date_logged`, when it was recorded. Its format is Date | Summary | Source (Entry ID). Appendix B (Documents Reviewed) summarizes `documents-reviewed.yaml` as a table.